**Q: Zoom Meeting SDK for Windows: are there examples for recording, chat, captions or breakout rooms?**

There is one for each. The `zoom-meeting-sdk-windows` skill, part of the partner-built Zoom plugin in Anthropic's knowledge-work-plugins repository, lists four feature examples that match those needs. LocalRecording covers local MP4 recording. ChatDemo shows in-meeting chat functionality. CaptionDemo handles closed caption/live transcription. BreakoutDemo demonstrates breakout room management. They appear in the skill's table of available examples alongside SkeletonDemo, the minimal join-meeting example that it recommends starting with, and its raw data examples.